**A vendor domain has to go on the blocked list and a service credential needs replacing in our Claude Tag Bundle. Can code do either?**

Both are among the parts of a Bundle that you can change with the Claude Tag API. A Bundle is a named set of access that you attach to Slack channels or workspaces, and its editable parts include:

- the instructions for Claude
- GitHub repositories
- the plugins that the Bundle loads
- credentials for outside services
- allowed and blocked domains

Making any of these changes takes an Enterprise Admin API key with the `write:claude_tag` scope. The API is in beta and available only to Claude Enterprise organizations. One limit applies to the credentials: no endpoint returns a credential's secret.